After instrumenting her code with the Anthropic SDK, the builder of an event-planning agent sees the request go out and the answer return forty seconds later. What happened in between is blank. The agent uses server tools and reaches a venue calendar through the MCP connector, and both kinds of tool are run by the API.

The gap is expected with OpenTelemetry SDK tracing alone. On Claude Platform, four things are captured by API tracing and not by SDK tracing: each model run within a request, Managed Agents turns, server tools run by the API, and MCP connector tools run by the API. To fill in the blank, someone with the Admin permission adds a destination in the Claude Console or with the Admin API. API tracing is available on the Claude API, Claude Platform on AWS, and Claude Models on Google Cloud (Anthropic managed).